A developer is speeding up a news-digest service on the Claude API. The editor approved money for testing but never said how much each digest may cost, and never said that speed matters at any price. Several ideas on the list would make each digest more expensive.

In a measured latency search, a comparison of many speed changes on an eval (a scored task set), such ideas are paid levers. Unless a cost limit per task has been named or speed at any price accepted, they are priced and described but not measured. Each is noted with wording such as "not tried: above your cost limit".

There is an exception for pairings that could stay within the limit, which can be measured. A larger model or higher effort level is also handled differently: it gets a quick first pass, because its cost is known only after running.